# Worked example: which machine needs which Claude Code version?

An operator runs the Claude apps gateway, the self-hosted server that forwards Claude Code requests to a model provider known as an upstream. Four requests come in, and each has a version condition on either the gateway server or the developer machine.

**Request 1: add Claude Platform on AWS as a failover upstream.** The gateway forwards inference to Amazon Bedrock, Claude Platform on AWS, Claude Models on Google Cloud (Anthropic managed), Google Cloud's Agent Platform, Microsoft Foundry, and the Anthropic API, translating models per upstream and failing over between them. Claude Platform on AWS has a gateway version requirement, as do Amazon Bedrock Mantle and Claude Models on Google Cloud (Anthropic managed), so the operator checks the gateway version first.

**Request 2: enable Claude Desktop.** This condition is also on the server, which needs Claude Code v2.1.203 or later. The operator then opts the policy in with a `desktop` key.

**Request 3: a developer on v2.1.250 expects the 1M token context window with Opus 4.7.** Fable models, Sonnet 5 and later, Haiku 5.5, and Opus 4.7 and later get the 1M window by default through the gateway. The default for Fable and Opus models requires v2.1.287 or later on the developer machine, so this laptop needs the upgrade.

**Request 4: the same developer wants auto mode.** Auto mode is available on gateway sessions for supported models, and some of those models need a particular Claude Code version on the developer machine. The gateway forwards what the upstream needs for auto mode's server-side action checks. Before v2.1.207, gateway sessions required `CLAUDE_CODE_ENABLE_AUTO_MODE=1`, which the managed policy `env` block could deliver; v2.1.250 is past that point.